**Forwarding an outside message while a Claude tool call is pending**

An outside message that reaches Claude during a pending async call on the Claude API can be mistaken for the awaited result. An application that has to pass such a message along should have its code state the origin and avoid making the outside text the sole content of a `user` message. Risky steps still need enforcement in code. These precautions are the recommended handling for relayed text.